**Q: A friend's company uses MCP tunnels in claude.ai every day, so I figured the feature has the same status on the API side. Right?**

The status isn't the same. An MCP tunnel gives Claude a path to a Model Context Protocol (MCP) server inside a private network, and it exists in two products at different stages. In Claude Enterprise, which is where organization members use tunnels in claude.ai, MCP tunnels are available. On Claude Platform, which covers apps and agents built with the Messages API or Managed Agents, they are in research preview.

For your API work, request access to the research preview. Claude Enterprise access is a separate route that goes through the organization's Anthropic account team.